`ModelHint.name` is the model name hint an MCP server can supply for sampling, and the client SHOULD treat it as a substring of a model name:

- `claude-3-5-sonnet` should match `claude-3-5-sonnet-20241022`.
- `sonnet` should match `claude-3-5-sonnet-20241022`, `claude-3-sonnet-20240229` and so on.
- `claude` should match any Claude model.

`ModelHint` is deprecated as of Model Context Protocol version 2026-07-28 (SEP-2577).